A security operations lead is deciding how long her analysts should expect to wait for an automated investigation to come back. One real reference point is Outtake's Recon Agent, an autonomous cyber investigator built on Claude, whose run times Anthropic reported on July 22, 2026.

At that date, the agent's sessions ran a median of 16 minutes. The median was not a ceiling, because sessions routinely stretched to an hour and beyond. The longest run up to then lasted two hours of agentic work before returning results.

According to Anthropic's article, these investigations can require agents to run autonomously for long periods. In a session, the Recon Agent gathers and classifies evidence, follows leads to connected infrastructure, maps the network in a graph, and produces a report.